**Q: If a platform's assistant describes a holding in words but doesn't give the number, Claude can work out a figure from the description, right?**

It is told not to. The alts-brief skill, part of Anthropic's Claude for Financial Advisors plugin, sets a strict rule for the reads Claude finishes inline, meaning itself and not through a subagent, from platforms that answer in prose. A field is filled only from a figure the platform labels as that field. When the platform does not hold a field, Claude is instructed to quote the platform's own words about it and never to turn those words into a figure. A number appears in a field only when the platform attached that number to that field.